To repoint a Ruby, PHP, or C# application from Claude Models on Google Cloud (Google managed) to Claude Models on Google Cloud (Anthropic managed), edit the code that imports and creates its SDK client. Ruby code that created `Anthropic::VertexClient` now creates `Anthropic::GoogleCloudClient`. For PHP, `Anthropic\Vertex\Client` becomes `Anthropic\GoogleCloud\Client`. A C# project drops `AnthropicVertexClient` and uses `AnthropicGoogleCloudClient`.